An existing Anthropic organization can't be converted into one for Claude Models on Google Cloud (Anthropic managed). The rule also holds for an organization that you use with the Claude API directly. Treat the move as a cutover to a new organization, and create that organization before anything else. The account setup steps create it for your Google Cloud project, starting with a subscription in Google Cloud Marketplace.